**One unqualified status, one with a restriction**

Both HIPAA and zero data retention are open to requests in which Claude sets its own amount of reasoning, but the two are not worded alike. HIPAA eligibility is stated plainly, while zero data retention comes with restrictions whenever the model belongs to the Covered Models group. These statuses apply to `/v1/messages` and belong to adaptive thinking, the Claude Platform feature requested like this:

```json
{"thinking": {"type": "adaptive"}}
```